**I only want to rename an old GitHub Actions federation rule. Surely the match conditions don't matter for that?**

They can matter. For rules on well-known shared issuers (GitHub Actions, GitLab, Buildkite, Terraform Cloud, Google), the Claude API's beta Update Federation Rule endpoint re-checks on every update that the rule constrains tenant identity. That constraint is an identity-bearing claim, a tenant-pinning subject prefix, or a CEL condition referencing such a claim. If the stored match does not yet meet it, any update, even a rename or description change, must also supply a conforming `match` in the same request. Fill in your own prefix here:

```json
{
  "name": "prod-deploy-pipeline",
  "match": {"subject_prefix": "repo:YOUR_ORG/..."}
}
```

Because `match` is replaced as a whole object, include any other matcher fields you still need.